**My team uses Bitmovin for video, and a colleague told me its Claude connector only covers analytics. Is that right?**

No, the connector reaches further than analytics. According to Bitmovin's listing in the Claude marketplace, the Bitmovin connector lets you analyze Observability data and get insights on your ad performance, and it also lets you stream video with Player, manage Encoding jobs, run Stream Lab tests and manage support tickets from within Claude. Observability, Player, Encoding and Stream Lab are the names Bitmovin gives those parts of its platform. The listing closes its list of activities with "and much more".